Claude Opus 5 and earlier Claude Opus models are the starting points from which both Messages API rules of Claude Fable 5.2 count as breaking changes. One rule keeps adaptive thinking always on, so disabling thinking or setting `budget_tokens` returns a 400 error. The other rejects forced tool use, meaning `tool_choice` of type `any` or `tool`. Starting from Claude Fable 5 or Claude Mythos 5 is different: only the forced tool use rule breaks code, as those models already think adaptively at all times.